Monthly API credits for Claude Max, Ultra, and Team plans are claimed on claude.ai in four steps:

1. Open Settings > Billing as a Max or Ultra subscriber, or Organization settings > Billing as a Team Owner or Primary Owner.
2. Select "Link organization" in the API credits section.
3. Choose the Claude Console organization that should receive the credits, or create a new one.
4. Review the Supplemental Credit Terms, then link the organization.

The credits then appear in that organization's balance, ready to use.